A data science lead plans a week of heavy experiments and wants to see how fast her team's workspace may call Claude, change one of those ceilings for the week, and undo the change afterwards.

Two endpoints in the Claude API beta reference handle rate limits at the workspace level:

```
GET  /v1/organizations/workspaces/{workspace_id}/rate_limits
POST /v1/organizations/workspaces/{workspace_id}/rate_limits/{rate_limit_id}
```

The first, List Workspace Rate Limits, lists a workspace's rate limits. The second, Set Workspace Rate Limits, sets or clears rate-limit overrides for one rate-limit group in a workspace. Each `POST` acts on a single group and carries a `{rate_limit_id}` in its path. She reads the list first and then sets the override. When the week ends she calls the same `POST` endpoint again, because it clears overrides as well as setting them.